The Prior Authorization Review Skill is a Claude Code skill kept at `plugins/healthcare/skills/prior-auth` in Anthropic's GitHub repository anthropics/healthcare. It processes prior authorization (PA) requests sent by healthcare providers and validates medical necessity against coverage policies. Its target users are health insurance payer organizations: Medicare Advantage, Commercial and Medicaid MCOs. Everything it produces is a draft recommendation that appropriate professionals must review and confirm, and the payer organization remains fully responsible for all final authorization decisions.